The `web_search` tool's `allowed_domains` list (`allowedDomains` in Java and PHP, `AllowedDomains` in C# and Go) works alongside the environment's `allowed_hosts` in Claude Managed Agents (beta). Under `limited` networking, `allowed_hosts` names the hosts that can be reached, and it also applies to `web_search`. Entering the same sites in `allowed_domains` makes the tool search those sites.